**CS8803 when I define a record in my Claude console app**

*I always declare types at the top of a file. I put a `record` above `var client = new AnthropicClient()` in `Program.cs`, and now the build fails with CS8803. Is the Anthropic C# SDK doing something odd?*

The cause is the order of the file. CS8803 means that top-level statements must precede type declarations, so every `record`, `class` and `struct` definition belongs after the last top-level statement, at the end of `Program.cs`:

```csharp
using System;
using Anthropic;
using Anthropic.Models.Messages;

var client = new AnthropicClient();
var question = new Question("Hello, Claude");

var message = await client.Messages.Create(new MessageCreateParams
{
    Model = "claude-opus-5-6",
    MaxTokens = 1024,
    Messages = [ new UserMessageParam { Content = question.Text } ],
});

Console.WriteLine(message);

record Question(string Text);
```

Moving the record to the bottom, as above, clears the error.